**A dependency bot opened a PR that bumps `anthropic` from 0.x to v1. SDK updates are always drop-in, so I can just merge it, yes?**

Hold off on merging. Going from a 0.x release of the Anthropic Python SDK to v1 involves breaking changes, so your Claude API code needs a review first. The list of those changes is in the v1 migration guide, which is the file MIGRATION.md on the main branch of the anthropics/anthropic-sdk-python repository on GitHub:

https://github.com/anthropics/anthropic-sdk-python/blob/main/MIGRATION.md

Compare that list against the SDK calls your project makes, fix what is affected, and then take the upgrade. Check your interpreter as well, since the SDK requires Python 3.10 or later.